The `again.md` prompt belongs to the pull request review crew in the anthropics/claude-quickstarts repository, where Claude agents review pull requests. One of its instructions applies to every changed function or branch. Wherever the agent has already found one fault, it should search that same spot for another fault of a different kind. The wording is: "where you found one fault, look there for a second, different one".